Midway through a conference talk, a developer advocate reaches the setup screen and is tempted to press the buttons again so that the audience sees them work. The presenter notes for Anthropic's Research Desk workshop (Claude Managed Agents) warn against clicking **Create your agent** or **Staff the desk** again after the night-before prep.

Re-running either button works, but it creates duplicate resources and a fresh memory store. That orphans the seeded notes, the analyst notes that the prep run wrote to the original store.

The resources are durable, so he has other things to show. In Act 2 he opens the head of research agent in the Claude Console and shows its versions. In Act 6 the deployment from prep still points at the same resources, so he clicks **Run now** on it rather than creating a second one.